Comparing Claude models on cost per completed task calls for both a solve rate and a price. One data point from Anthropic's SWE-bench Pro coding subset pairs $1.19 USD for each solved task with 92.3% of 478 problems solved. It was produced by one run on August 26, 2026, with effort left at the default, and the model was Claude Fable 5.1.